**Q: My messages are short, so I assumed each one costs about the same. Yet my long thread in Claude Desktop (Claude for Government) seems to eat my allowance, and replies are slow to begin. Why?**

The text you just typed isn't the only thing being sent. Every message carries the entire conversation with it until Claude compacts, which is the app's term for summarizing the earlier part and continuing from the summary. As a result, a longer conversation draws more from your allowance, and Claude's responses can take longer to start.

Window size plays a part. A model with a context window of about one million tokens (1M) compacts later than one with about 200,000 tokens (200K), so the full conversation keeps getting sent for longer.